**How is binder charge calculated in Binder Gauntlet, and why does it count histidines separately?**

In Anthropic's Binder Gauntlet skill, the developability reference computes the pI (isoelectric point) and the net charge at pH 7.4 with biopython's ProtParam. Henderson–Hasselbalch with standard pKa values is the stated alternative. Histidine is reported as two numbers, the His count over the whole binder and the His count at the interface with the target. The reason given is pH-sensitive binding: tumour pH and endosomal pH are acidic, while the net charge is computed at pH 7.4.